`"disabled"` and `"between_tools"` are thinking types that Claude Sonnet 5.6 does not accept: sending either one produces a 400 error, whatever the effort level. An integration that ran an earlier model with thinking off should leave the `thinking` field (`Thinking` in C# and Go) out of the request and begin with `low` effort, the most token-efficient level. In the Python SDK, the migrated Messages API request looks like this:

```python
client = anthropic.Anthropic()

response = client.messages.create(
    model="claude-sonnet-5-6",
    max_tokens=4096,
    messages=[{"role": "user", "content": "Rewrite this sentence in plain English"}],
    output_config={"effort": "low"},
)
```